`anthropic.APITimeoutError` is the exception that the Anthropic Python SDK raises when a Claude API request times out. Timed-out requests are also retried, and the number of retries follows the `max_retries` setting. The code below catches the exception around one call.

```python
import anthropic

client = anthropic.Anthropic(timeout=20.0)
try:
    client.messages.create(
        model="claude-opus-5-6",
        max_tokens=1024,
        messages=[{"role": "user", "content": "Hello"}],
    )
except anthropic.APITimeoutError:
    print("The request timed out")
```